**Worked Example: Reciprocal Rank Fusion by Hand**

Reciprocal Rank Fusion (RRF) is the algorithm that Claude Academy's "Claude with Amazon Bedrock" course uses to merge the results of semantic vector search (`VectorIndex`) and lexical BM25 search (`BM25Index`) in a RAG pipeline. Its formula gives every document d one score:

```
RRF_score(d) = Σ(1 / (k + rank_i(d)))
```

Here rank_i(d) is the rank of document d in the i-th ranking system, and k is a constant. The typical value of k is 60. This example sets k to 1, which works well for clearer results.

**Step 1: Record both rankings.** Three text chunks come back from each index in a different order.

| Chunk | Rank from VectorIndex | Rank from BM25Index |
|---|---|---|
| Section 2 | 1 | 2 |
| Section 7 | 2 | 3 |
| Section 6 | 3 | 1 |

**Step 2: Add one term per index.** The first term uses the vector rank and the second uses the BM25 rank.

- Section 2: 1.0/(1+1) + 1.0/(1+2) = 0.833
- Section 7: 1.0/(1+2) + 1.0/(1+3) = 0.583
- Section 6: 1.0/(1+3) + 1.0/(1+1) = 0.75

**Step 3: Sort from highest to lowest.** A higher RRF score marks a more relevant chunk, so the final order is Section 2 first, Section 6 second and Section 7 third.

Section 2 and Section 6 each took first place in one index. Section 2 wins because it placed second in the other index, where Section 6 placed third. The unified ranking reflects each chunk's standing across all search systems, and only ranks, never the indexes' own scores, entered the arithmetic.